**Four questions after a fallback-enabled Claude call, and where to look**

After a Claude Messages API call with refusal fallbacks (beta) enabled, each debugging question has its own location. For the author of the message, read `.model`. To learn whether all models refused, compare `.stop_reason` with `"refusal"`. The points where one model gave way to another are `fallback` blocks in `.content`. The served-by signal is a `fallback_message` entry in `.usage.iterations`.

```bash
echo "$response" | jq -r '.model'
echo "$response" | jq -r '.stop_reason'
echo "$response" | jq '.content[] | select(.type == "fallback")'
echo "$response" | jq '.usage.iterations[]? | select(.type == "fallback_message")'
```